**Can I keep Claude Managed Agents definitions in version control like the rest of my config? Is there a tool that pushes them up?**

Yes, and it is the recommended approach. Define your agents and environments as version-controlled files, then sync them with `ant apply`, a command of the Anthropic CLI:

```bash
ant apply
```

With this arrangement the CLI handles creating and updating those resources, while your application starts sessions using the stored agent ID, in Ruby through `client.beta.sessions.create`.

The Ruby SDK can also create the same resources in code, with `client.beta.agents.create` and `client.beta.environments.create`. That path is meant for cases where resources must be provisioned programmatically. Even then, a production application makes the create call during setup and keeps it out of the request path.